A broken bucket can still look fine in the Admin API, so new objects under `slab/` are the thing to watch in Enterprise Frontier Safeguards (EFS) customer-owned storage, a Claude Platform beta. For buckets in the `available` or `active` state, the External Storage record carries the result of the most recent check, and a failed result appears in the Claude Console as **Failed last check**. That result is `status.healthy`, which may remain `true` even once the bucket no longer works.